# Five mistaken beliefs about Agent Skill security in enterprises

Admins who govern Agent Skills (directories of instructions, scripts and resources for Claude) can correct these assumptions before approving a deployment.

**"The platform is secure, so this Skill is too."** Two questions are being merged here. Whether Skills are safe in general is a matter of platform-level security. Whether one particular Skill is acceptable is decided by vetting it with a risk tier assessment and a review checklist before approval.

**"A Skill is only text, so a quick look is enough."** A malicious Skill can direct Claude to run arbitrary code, open sensitive files or transmit data externally. Installing one calls for the rigor used when installing software on production systems, and a Skill from an untrusted source should never be deployed without a full audit.

**"Automated scanning makes manual review unnecessary."** Claude Enterprise scanning looks for signs of malicious behavior, among them hidden code execution, transfer of your data to an outside service, and instructions that tamper with Claude's safeguards. Turn it on where it is available, and keep the checklist, because scanning complements it without replacing it.

**"Enabling the setting checks our whole library."** The **Plugin security scanning** setting (claude.ai, **Organization settings**, **Policy settings** page) affects custom Skills that members upload or edit in claude.ai or Claude Cowork afterward. Skills already in the organization when it was turned on are outside its scope.

**"Console uploads get scanned."** Scanning does not cover the Claude API. Uploads through the Skills API (`/v1/skills`), including those made from the Claude Console, go unscanned, so API deployments depend on the review checklist and version pinning. Organizations with certain data handling configurations, such as customer-managed encryption keys (CMEK), zero data retention (ZDR) or HIPAA readiness, are also excluded.